**Q: Upgraded self-hosted Claude Managed Agents from 0.14.0. One agent can't start sessions, and another stopped searching the web without any error. Related?**

Very likely, because both symptoms match a changed default. In releases after 0.14.0, the web tools, `web_search` and `web_fetch`, are off until you turn them on.

While they're off, agents fail in one of two ways. An agent that names `web_search` or `web_fetch` and leaves that tool on is unable to start sessions. Any other agent keeps running but loses the tools, and no error tells you so.

The fix for both is to turn on web tools in your deployment. Anyone upgrading from 0.14.0 or earlier whose agents rely on either tool should include that step in the upgrade.